An esports analytics company reaches Claude through Microsoft Foundry and wants its match-report procedure packaged once and loaded on demand. The engineer finds instructions phrased for the Claude API and is unsure whether they apply.

They do. Agent Skills, directories of instructions and resources that Claude uses when relevant, follow the Claude API details on the cloud platforms that offer them: list each Skill's `type` and `skill_id` in `container.skills` and include the code execution tool. Exceptions concern sharing scope and each platform's availability. Skills are stable on Claude Platform on AWS, Claude Models on Google Cloud (Anthropic managed) and Microsoft Foundry. On Foundry they cover Hosted on Anthropic deployments only, and the version download endpoint, `GET /v1/skills/{skill_id}/versions/{version}/content`, is not supported.

Beyond those platforms, Skills also work in Claude Managed Agents, Claude Code and claude.ai.